A model call whose response keeps delivering data can still be canceled by a self-hosted Claude Managed Agents server, because the call has an overall limit of 20 minutes by default, with retries counted. A different limit handles stalls: after 5 minutes by default with nothing delivered, the server gives up that one attempt. The overall limit is `limits.model_call_timeout` (`CMA_LIMITS__MODEL_CALL_TIMEOUT`), and the stall limit is `limits.stream_idle_timeout` (`CMA_LIMITS__STREAM_IDLE_TIMEOUT`).